**Reporting Haiku 5.5 long-prompt costs at your own rates**

Haiku 5.5 has long-prompt rates, and an administrator can supply the organization's own figures for them in Claude Code v2.1.334 or later. Those figures form a second set of five rates, `input`, `output`, `cacheRead`, `cacheWrite5m`, and `cacheWrite1h`, written next to `abovePromptTokens: 100000`. All six entries go into one nested object inside the Haiku 5.5 row of `overrides`, within the `modelPricing` key that Claude Code reads from managed settings. The nested object's name is `longPrompt`.